**Comparing the Aiera Plugin's Tool Groups by Name**

The Aiera plugin, a Claude marketplace plugin for financial data, names its tools in recurring patterns. Setting five groups and the sector tool side by side shows where the patterns repeat and where they break.

| Group | Tools |
|---|---|
| Indexes | `get_available_indexes`, `get_index_constituents` |
| Watchlists | `get_available_watchlists`, `get_watchlist_constituents` |
| Sectors | `get_sectors_and_subsectors` |
| Equities | `find_equities`, `get_equity_summaries` |
| Filings | `find_filings`, `get_filing` |
| Company documents | `find_company_docs`, `get_company_doc`, `get_company_doc_categories`, `get_company_doc_keywords` |

Indexes and watchlists mirror each other. Each has one tool whose name starts with `get_available_` and a second whose name ends in `_constituents`. Neither group includes a `find_` tool, and the single sector tool is likewise a `get_` tool, with sectors and subsectors covered under one name.

Equities and filings follow a second pattern, a `find_` tool paired with a `get_` tool. The pairs differ in the second name. For filings it is the singular `get_filing`, while for equities it is `get_equity_summaries`, a plural that refers to summaries.

Company documents begin with the same pattern as filings, through `find_company_docs` and `get_company_doc`, and then add two more. The extra tools, `get_company_doc_categories` and `get_company_doc_keywords`, bring the group to four, twice the size of the index, watchlist, equity or filing groups.